Nobody watches the screen when a library's catalogue tool asks Claude for long book blurbs. The C# service streams the request, yet its loop does nothing with the events except wait for the end, and the maintainer would like that loop gone.

With the Claude API C# SDK, a single line streams the request and hands back the finished `Message`, which the SDK builds with its content, tool inputs, stop reason and usage:

```csharp
Message message = await client.Messages.CreateStreaming(parameters).Aggregate();
```

Here `parameters` is the `MessageCreateParams` object describing the request. `.Aggregate()` suits cases where the final message is the only thing wanted. It should replace the loop, not follow it, since each pass over a stream sends a new request. If blurbs must later appear live, `.CollectAsync(aggregator)` with a `MessageContentAggregator` is the route instead.